**The point at which Python requests must stream**

About 21k tokens is the dividing line in the Anthropic Python SDK: a Claude Messages API request that sets its output limit above that figure has to use streaming. Code that wants a very long reply from a single non-streaming call picks a number just below the line, such as 20000, and passes it as `max_tokens`.

```python
client = anthropic.Anthropic()
response = client.messages.create(
    model="claude-opus-5-6",
    max_tokens=20000,
    messages=[{"role": "user", "content": "Write a detailed history of cartography"}],
)
```